`display` (`display_` in Ruby, `Display` in C# and Go) belongs to the thinking configuration of a Messages API request and unlocks thinking text on Claude Sonnet 5.6. It takes `"updates"`, which needs the `thinking-display-updates-2026-08-18` beta header, or `"summarized"`:

```json
"thinking": { "type": "adaptive", "display": "summarized" }
```

With the value set, the interface renders `text` blocks and non-empty `thinking` blocks in their order of arrival. The prompt can also ask the model for progress updates.